To keep a wallet address from ever being shell-interpolated into a URL string, a DeBank request can supply it through curl's `--data-urlencode` option together with `-G`, leaving the endpoint URL as a fixed string. The request for DeFi positions takes this shape:

```bash
curl -s -G \
  -H "AccessKey: ${user_config.DEBANK_API_KEY}" \
  --data-urlencode "id=$WALLET_ADDR" \
  "https://pro-openapi.debank.com/v1/user/all_complex_protocol_list"
```

This pattern is prescribed by tres-asset-balance-validation, the TRES Finance plugin skill for Claude Code that validates TRES wallet balances against DeBank.